**Q: For my RAG project with Claude on Vertex AI, I was going to slice every document into equal-sized pieces because it seems easiest. Is there a catch?**

That method is called size-based chunking: you divide a document into chunks of approximately equal character or word count. It is the most straightforward approach for a RAG (Retrieval Augmented Generation) pipeline, it is easy to implement, and it works reliably across different document types.

There are two catches. Words get cut off mid-sentence, and chunks lose important context. A chunk might, for example, leave out the section header that explains what its content is actually about. Adding overlap between neighboring chunks addresses these problems.